**How semantic tool search works in a Claude application**

An application built on the Claude API can hand Claude every tool definition up front, but beyond roughly 100 tools that becomes impractical. The Claude Cookbook recipe "Tool search with embeddings" (published November 24, 2025, written in Python for `claude-sonnet-5-5`) takes another route: Claude starts with a single `tool_search` tool, and client-side code finds the relevant tools on demand.

The search is semantic, which means that it compares what texts mean instead of looking for shared keywords. To make meaning comparable, every tool definition is turned into an embedding, a vector of numbers that captures the semantic content of a text. Tool definitions are structured JSON objects with names, descriptions and parameters, so the conversion has two stages. Each tool is first rewritten as human-readable text, and SentenceTransformer's all-MiniLM-L6-v2 model then produces a vector from that text.

Texts that mean similar things end up with vectors that lie near one another in vector space. Cosine similarity is the measure of that nearness.

A search runs in three steps:

1. **Embed the query.** Claude's natural-language request is converted into the same vector space as the tools.
2. **Calculate similarity.** The code computes cosine similarity between the query vector and every tool vector.
3. **Rank and return.** Tools are sorted by score, and the top N matches come back.

Exact tool names are therefore unnecessary. In this recipe, `claude-sonnet-5-5` can search with a phrase such as "I need to check the weather" or "calculate investment returns" without knowing what any tool in the library is called.